**Seeding a Messages API conversation with a hand-written Claude reply**

*For a test fixture I want a canned greeting exchange before the real question. Will the API object that Claude never actually said my "assistant" line?*

It won't. Earlier `assistant` messages in a Messages API request can be written by you:

```python
messages=[
    {"role": "user", "content": "Hello, Claude"},
    {"role": "assistant", "content": "Hello!"},
    {"role": "user", "content": "Can you describe LLMs to me?"},
]
```

Position matters, though. An `assistant` message placed last in `messages` is a prefill, text that Claude continues as its response. Only Claude 4.5 and earlier models accept a prefill, unless the model is retired on your platform; all other models return a 400 error. End your fixture with a `user` message, as above.